A partner who signs off junior staff's advice letters refuses to approve any conclusion he cannot trace to its authority. He also wants advice to reflect what the firm has already written on a subject.

Revax, an AI tax research assistant available for Claude through the Claude marketplace, says its answers meet both demands. By Revax's description, each answer is fully researched and grounded in two things: authoritative sources, and the knowledge base of the user's own firm. The answers carry citations to the underlying legislation, case law, and guidance.

When a junior asks Revax a corporation tax question, the partner can therefore expect, on Revax's claim, a reply that points to the statute, decision or guidance behind it. His review consists of following those citations, and Revax offers retrieval of cited passages for that purpose.